Six years is the retention period for activities on the Compliance API Activity Feed, Access Transparency events included, but a copy of each event's leaf fields outlasts that limit. Those fields sit in entry bundles that never expire, survive deletion of the organization, and cannot be amended or removed by you through the read-only endpoints. Anthropic does not remove them either, since catching removed entries is the purpose of the record that contains them: the Access Transparency transparency log (beta).